# Field guide: the `github_repository` resource in Claude Managed Agents

Sessions in Claude Managed Agents take a `resources` array at creation. An entry of type `github_repository` asks the platform to clone a repository into the session's container. The entry has five fields, and three of them are mandatory.

| Field | Needed? | What to put there |
|---|---|---|
| `type` | Required | The literal string `"github_repository"` |
| `url` | Required | The repository's GitHub URL |
| `authorization_token` | Required | A GitHub Personal Access Token (PAT) that has access to the repository |
| `mount_path` | Optional | The directory to clone into; `/workspace/<repo-name>` if omitted |
| `checkout` | Optional | A branch or a commit; the default branch if omitted |

**The token.** API responses never echo `authorization_token` back. For a fine-grained PAT, the permission level decides what the agent can do: `Contents: Read` is enough to clone and nothing more, while `Contents: Read and write` covers pushing changes and creating pull requests.

**The checkout.** Two shapes are accepted, `{type: "branch", name: "..."}` and `{type: "commit", sha: "..."}`. The second key differs: `name` for a branch, `sha` for a commit.

**More than one repository.** Each entry describes a single repository, so a session that needs three repositories lists three entries.

The smallest valid entry, in TypeScript, relies on both defaults. Here `agent` is an agent created earlier and `envId` is the ID of an environment, the configuration template for the container:

```ts
const session = await client.beta.sessions.create({
  agent: agent.id,
  environment_id: envId,
  resources: [
    {
      type: 'github_repository',
      url: 'https://github.com/owner/repo',
      authorization_token: process.env.GITHUB_TOKEN,
    },
  ],
});
```

This clones the default branch into `/workspace/repo`.